**Does the order of my `except` clauses matter?**

*I listed `ProcessError` first around my `query()` loop and `ResultError` after it. Fine, or not?*

Swap those two. In the Claude Agent SDK for Python, `ResultError` is a subclass of `ProcessError`, so an earlier `ProcessError` clause would catch it first. The standard pattern wraps the `async for` loop in `try` and catches `CLINotFoundError`, then `ResultError`, then `ProcessError`, then `CLIJSONDecodeError`:

```python
try:
    async for message in query(prompt="Hello"):
        pass
except CLINotFoundError:
    print("Please install Claude Code")
except ResultError as e:
    print(e.result or e.errors)
except ProcessError as e:
    print(f"Process failed with exit code: {e.exit_code}")
except CLIJSONDecodeError as e:
    print(f"Failed to parse response: {e}")
```